**So if our cloud provider throws capacity errors for just one instance type, oncall-kit's example treats that as something to announce rather than something to fix. Have I got that right?**

Yes. The fictional runner-infra triage reference in Anthropic's oncall-kit says that capacity errors on one instance type, with the others fine, usually mean a stockout: the provider is out of that machine type. Builds are slow in that situation, not broken. The example calls it an "overcast" fact, not a stormy one, and says to communicate it rather than treat it as a bug to fix. Proposing a fallback instance type is suggested only if policy names one. Its sample check queries `{{logs}}`, the placeholder for the team's log store, for provisioning errors over the last 2 hours.